`cache_read_input_tokens`, `cacheReadInputTokens` and `CacheReadInputTokens` are three spellings of one value in the Claude SDKs: the number of tokens a request was served from the prompt cache. The snake_case form belongs to Python, TypeScript, Ruby and Rust. PHP and Java use the camelCase form, with Java calling it as a method. Go and C# capitalize the first letter.

```
response.usage.cache_read_input_tokens   // Python, TypeScript, Ruby, Rust
$message->usage->cacheReadInputTokens    // PHP
resp.Usage.CacheReadInputTokens          // Go, C#
.usage().cacheReadInputTokens()          // Java
```